`initial_events` (`initialEvents` in Java and PHP, `InitialEvents` in C# and Go) decides whether creating a Claude Managed Agents (beta) session also starts its work. A session is an agent instance within an environment. When the create request has no `initial_events`, the session is registered and then performs no work until events are sent to it. One thing does begin right away: the environment's sandbox starts provisioning at creation, which keeps that setup from delaying the agent's first tool call.